**What are the rules for the ranges in Claude Code's `gatewayInternalNetworks`? I pasted in the sample value and it was rejected.**

The sample shows only the shape:

```json
{
  "gatewayInternalNetworks": ["203.0.113.0/24"]
}
```

`203.0.113.0/24` is a documentation range, and Claude Code refuses those, so substitute your organization's own public block. It likewise refuses ranges that VPN and NAT64 clients use locally, along with reserved space from which no network is numbered, multicast for instance.

This managed setting (v2.1.268 or later) is an array of strings. It holds up to four IPv4 CIDR blocks, each with a prefix from `/8` to `/32`. The blocks can't overlap each other, and none may overlap private address space.